An architect's assistant that drafts building-permit narratives is nearly ready for outside firms, each of which will pay for its own Claude usage. The lead developer has been crossing items off: no approval queue, no DNS record, no homepage. She is about to cross off the app's client authentication too, reasoning that everything else was waived.

That item has to stay. Her company has invoiced billing, meaning Anthropic invoices it for API usage and it buys no prepaid credits. For a Linked billing app (Claude Platform OAuth, a Beta Service whose behavior can change), invoiced billing removes Anthropic's review, the domain proof and the homepage requirement, but client authentication still has to be set up before publishing. She should finish that setup, then click **Publish app** in the Claude Console and confirm with **Publish app** in the dialog box.